**Liability and input formats: two production considerations**

Liability and document formats both need attention, alongside parallel API calls, when Claude legal summarization goes to production. On liability, an error in a summary could have legal consequences for the organization or its clients. Disclaimers or legal notices should therefore clarify that AI generated the summaries and that legal professionals should review them. On formats, the data extraction pipeline has to convert every file type that is expected to arrive, such as PDFs, Word documents and text files.